**Copied my streaming loop over to `client.Beta.Messages`: does the collector change?**

*Long-time C# dev here. I duplicated a working loop that uses `MessageContentAggregator` and pointed the copy at `client.Beta.Messages`. I figured the helper stays as is. Right?*

The helper needs to change. An aggregator is the class in the Claude API C# SDK that collects stream events as you read them so that the SDK can give you the final message, and there are two:

- `MessageContentAggregator` goes with `client.Messages`.
- `BetaMessageContentAggregator` goes with `client.Beta.Messages`.

So the copy should use `BetaMessageContentAggregator`, while the original loop keeps `MessageContentAggregator`. In both versions, collect the events in the pass where you handle them, since each pass over a stream sends a new request.